# Troubleshooting: An MCP Implementation Built From SEP-2575 Disagrees With Its Peers

**Applies to:** Model Context Protocol (MCP) clients and servers written from the text of SEP-2575, "Make MCP Stateless" (created 2025-06-18, status Final).

**Underlying cause:** SEP-2575 is kept as a historical record of what was accepted. The specification was changed after the SEP reached Final, and the current version at modelcontextprotocol.io/specification holds the authoritative requirements. The three symptoms below correspond to changes made after finalization.

**Symptom 1: requests arrive with no client identity.**
PR #3002 made `io.modelcontextprotocol/clientInfo`, the request metadata that identifies the client, optional. A client SHOULD send it on every request, but one that is specifically configured to leave it out is permitted to. Fix the server so that it does not depend on the field being present.

**Symptom 2: the discovery result has no top-level `serverInfo`.**
The field `DiscoverResult.serverInfo` was removed by PR #3002 so that server identity would not have duplicate representations. Read `io.modelcontextprotocol/serverInfo` from the result's `_meta` field instead. On the server side, this metadata SHOULD accompany every result, not only discovery results, unless the server is specifically configured to omit it.

**Symptom 3: a result arrives on a `subscriptions/listen` stream just before it closes.**
The SEP stated that a subscription has no natural completion result. PR #2953 replaced that statement by defining a `subscriptions/listen` result for graceful closure initiated by the server. A client treats it as the server's signal of an orderly end. A server that closes such a stream SHOULD send this result first.